# A pairing session on output formats for the Claude API

**Ines:** My JSON prompt only says to return `sentiment`, `key_issues` and `action_items`. What is missing?

**Tomas:** The shape of each value. Write it beside the key: `"sentiment" (positive/negative/neutral)` for the allowed categories, `"key_issues" (list)` for a list, and `"action_items" (list of dicts with "team" and "task")` for nested objects. If the JSON must follow a schema and you need no extra flexibility, use the structured outputs feature instead.

**Ines:** My second job produces an XML sales report. Does the same idea carry over?

**Tomas:** Give Claude a skeleton. Put `<summary>`, `<top_products>`, `<regional_performance>` and `<action_items>` inside `<report>`. Fill the fields with format samples, and add `...` after whatever repeats:

```text
<product>
    <name>Product Name</name>
    <revenue>$0.00</revenue>
    <units>0</units>
</product>
...
```

`$0.00` stands for money and `0` for a count. A growth field would get `0.0%`.

**Ines:** A teammate also prefills the reply. What is that?

**Tomas:** You write the first part of the `Assistant` turn yourself and Claude continues it. Check your model first, because Claude 4.6 and later models and Claude Mythos Preview don't support it.

**Ines:** On a model that does, must the prefill end on a complete tag?

**Tomas:** No. In one sales example it holds the opening `<report>` and `<summary>` tags and breaks off at `<metric name=`. Claude's reply picks up with `"total_revenue">$842,567.00</metric>` and keeps going until `</report>`.

**Ines:** Then the reply alone lacks the beginning of the report.

**Tomas:** Right. On models that support prefilling, the response leaves out the text you supplied, so the whole report is your prefill with the response appended to it.